**Workstation checklist for an EFS onboarding day on Google Cloud**

Prepare the terminal and Python environment before adding an end customer to Enterprise Frontier Safeguards (EFS), the beta (Preview on Google Cloud) that platforms use to serve Claude to their own customers while storing retained data in their own bucket. The checklist covers Claude Models on Google Cloud (Google managed).

1. **Confirm the case is standard.** The usual steps fit a new end customer on your product and your bucket. Other situations have their own rules.
2. **Drop the setup credentials.** Before the first end customer, run `unset ANTHROPIC_AUTH_TOKEN` and leave the admin profile. Sign in with the CLI to your default workspace, or pick another credential for onboarding calls.
3. **Have two values at hand.** The default workspace's ID goes into profile creation as `workspace_id`. The Google Cloud project ID matters for a different reason: the project separates EFS traffic from other traffic, the role that a workspace plays on Claude Platform.
4. **Install the SDK's Google Cloud support** and build both Python clients. The region must be one where you saved a bucket.

```python
import anthropic
from anthropic import AnthropicVertex

profiles_client = anthropic.Anthropic()  # create and retrieve user profiles
vertex_client = AnthropicVertex(project_id="my-project", region="us")  # send messages
```

5. **Keep the listing command ready.** The first request for an active profile is a test, sent ahead of real traffic, and a new file should appear within a few minutes:

```bash
gcloud storage ls --long --recursive gs://YOUR_BUCKET_US/slab/
```

6. **Know the storage error.** When the test fails with `storage_bucket_required`, verify that the region's bucket is active and that you turned on EFS for the project.